Mei-Ling has been asked to add a meeting feature to her firm's Windows app, and no sample covers it. She needs a general method, and she needs to find where in Zoom's library the feature lives.

Two concept documents in the zoom-meeting-sdk-windows skill address those needs; the skill belongs to the partner-built Zoom plugin in Anthropic's knowledge-work-plugins repository. The SDK Architecture Pattern, at `concepts/sdk-architecture-pattern.md`, is the universal implementation pattern for the Zoom Meeting SDK for Windows, and the skill routes the question "How do I implement [feature]?" to it. The Singleton Hierarchy, at `concepts/singleton-hierarchy.md`, is a navigation guide to the SDK services, 4 levels deep.

Mei-Ling reads the architecture document for the method, then uses the hierarchy to navigate to the controller for her feature.